**Bedrock and Vertex support in the Anthropic TypeScript SDK during 2024**

Bedrock support in the Anthropic TypeScript SDK (anthropic-sdk-typescript) gained the messages API in version 0.16.0, released on 2024-03-04. Vertex support changed in version 0.19.0 (2024-03-19), which added overriding of Google auth and reported that the API was no longer in private beta. Token counting for Vertex was added in version 0.33.0 on 2024-12-17.